The `max_tokens` parameter of a Claude structured outputs request limits more than the JSON that the caller receives. Thinking tokens count toward it, and many models have thinking on by default. Output that the response doesn't return can count toward it as well. The guideline is to leave room for about twice the expected output, with thinking included in the estimate. This Python request leaves room for roughly 1,000 tokens of expected output:

```python
import anthropic

client = anthropic.Anthropic()

response = client.messages.create(
    model="claude-opus-5-6",
    max_tokens=2048,
    messages=[{"role": "user", "content": "Extract the city: Ana moved to Lisbon."}],
    output_config={
        "format": {
            "type": "json_schema",
            "schema": {
                "type": "object",
                "properties": {"city": {"type": "string"}},
                "required": ["city"],
                "additionalProperties": False,
            },
        }
    },
)
```